**Q: The compiler says `Anthropic5xxException` doesn't exist in my retry wrapper, though I've imported the client and message namespaces. Did I get the name wrong?**

The name is right, and the missing piece is an import. Exception types in the Anthropic C# SDK for the Claude API have a dedicated namespace, `Anthropic.Exceptions`. Neither `Anthropic` (the client and top-level options) nor `Anthropic.Models.Messages` (non-beta request and response types) is where they are defined. Add this line to the wrapper's file:

```csharp
using Anthropic.Exceptions;
```

Along with `Anthropic5xxException`, that namespace defines `AnthropicRateLimitException` and `AnthropicApiException`, both of which your error handling code can then reference. Those three are not the full list, as `Anthropic.Exceptions` contains other exception types too.